By default, developers who reach an LLM gateway through Claude Code authenticate with a gateway credential. An organization that would rather have them use their company accounts can switch on company sign-in, provided its machines run Claude Code v2.1.347 or a newer version. The switch is an object-valued key in managed settings that has no value until an administrator sets one, and its name is `inferenceIdpOidc`.